**What the Claude Console checks before operator-only authentication is turned off**

The Claude Console checks only three things before you turn off operator-only authentication, the Linked billing default that lets your operator service account bill customers without their tokens (Claude Platform OAuth, beta). The app must have `billing:attribution`, `offline_access`, and a default workspace. Two further checks fall to you: that your store holds a refresh token for every linked customer, and that requests with their access tokens work.